Developers who keep their backend on Google Firebase and want to build and manage it without stepping outside their development workflow can link Claude Code to Firebase directly. The link is an MCP integration for Google Firebase, packaged as a plugin. It appears in the Claude plugin marketplace under the name Firebase, at the address claude.com/marketplace/plugins/firebase.